`pg_stat_activity` and `--timeout 30m` are two safeguards for the database migration in a Kubernetes upgrade of self-hosted Claude Managed Agents. Check `pg_stat_activity` in your database first: it should show no long-running query or transaction, as either can block the migration. Add `--timeout 30m` to the server chart upgrade if the database is larger than a few gigabytes, so that Helm waits for the migration:

```bash
helm upgrade cma-server kubernetes/server/chart --namespace cma-server -f cma-server-values.yaml --wait --timeout 30m
```